A risk analyst modeling cyber losses wants to know how far escalated attacks get before a defender stops them. Anthropic's case study on eSentire, the managed detection and response provider whose Atlas platform runs investigations with Claude, breaks this down for 12 months of production. It covers nearly 10,000 escalated incidents across more than 1,400 customers. Of those, 31% were blocked before execution and 18% were attempted attacks that failed. The largest share, 36%, were identity compromises detected and remediated before attackers accessed business data. Another 14% were device compromises where the security operations center (SOC) detected activity, isolated the host, and drove remediation.